An archived environment in Claude Managed Agents (beta) treats old and new sessions differently. Sessions that were already using it continue to run. New sessions cannot reference it, so its ID is no longer usable as the `environment_id` that session creation requires. An environment, the reusable template for session containers, becomes archived through `POST /v1/environments/{id}/archive`, which also makes it read-only and has no reverse operation.